Building a custom mobile video session on Zoom starts, in the partner-built Zoom plugin for Claude, with the app's framework. React Native calls for the skill `zoom-video-sdk-react-native`, Flutter calls for `zoom-video-sdk-flutter`, and either one is combined with `zoom-oauth`. These combinations are set out by the plugin's `zoom-general` skill, in the anthropics/knowledge-work-plugins repository, under the names React Native Video Sessions and Flutter Video Sessions.